While an application for zero data retention (ZDR) sits with Anthropic, where should a Claude Platform vendor route that customer's requests? Every request to a model covered by the Platform Zero Data Retention terms stays out of the ZDR workspace, which is reserved for end customers Anthropic has approved. The vendor maintains a second workspace for everyone else, and those requests belong there: the workspace with 30-day retention.